**A moderation team ready for more work**

A fiction-writing community already employs moderators who know its genres well. The developer of its Claude-powered story helper would like those moderators to handle flagged cases, but has no cloud bucket planned and keeps the workspace on Anthropic-managed storage.

Enterprise Data Controls on Claude Platform fits. One of its options is to turn off Anthropic Human Review on Anthropic-managed storage. On that storage, Safety Cases (the flagged cases found by automated safety monitoring, which Anthropic runs) are reviewed by a small, specialized Anthropic team or by your team. Turning the review off can also turn on Access Transparency.

The organization gets the option by accepting the EFS and Enterprise Data Controls terms. It differs from Enterprise Frontier Safeguards (EFS, in beta), which needs your own bucket and always has Anthropic Human Review off.